The operations manager at a boutique firm wants to know where on disk each client's IP work is kept and what each file holds.

The ip-legal plugin in Anthropic's claude-for-legal repository keeps matter data under one directory. The practice profile sits in `CLAUDE.md`, and each matter has a folder named by its slug, a short identifier:

```
~/.claude/plugins/config/claude-for-legal/ip-legal/
├── CLAUDE.md
└── matters/
    └── <slug>/
        ├── matter.md
        ├── history.md
        ├── notes.md
        └── outputs/
```

`matter.md` records the client, counterparty, matter type, key facts and overrides. `history.md` is a dated log of events, decisions, drafts and reviews. `notes.md` holds free-form working notes. `outputs/` is an optional subfolder for skill outputs that belong to the matter. To learn when a draft was reviewed, she opens `history.md`; to see who the other side is, she opens `matter.md`.